**Why existing MCP notifications cannot report an incident**

Conveying "a P1 incident was created for service X" calls for subscription arguments, a payload schema and a payload. The notifications that the Model Context Protocol (MCP) already had offer none of the three, according to SEP-3415 (created 2026-10-05), the proposal for the Events extension. They only point at content that changed: a changed list is announced by the `list_changed` family, and a changed URI by `notifications/resources/updated`.